**What are my choices for Zoom RTMS camera video, and what does a 720p active-speaker setup look like?**

Four properties are configurable, according to the media-types reference in the RTMS skill of the Zoom plugin for Claude (anthropics/knowledge-work-plugins). The codec is H.264 (7), JPG (5) or PNG (6). Resolution is SD (1), HD 720p (2), FHD 1080p (3) or QHD 2K (4). Frame rate ranges over 1-30 fps and is typically 25. The data option is single active (3), speaker view (4), gallery view (5) or the single individual stream added in March 2026.

The plugin's example requests H.264 at 720p showing the single active speaker:

```javascript
const videoParams = {
  codec: 7,         // H.264
  resolution: 2,    // HD 720p
  fps: 25,
  data_opt: 3       // Single active speaker
};
```